A travel booking startup is restoring a backup of self-hosted Claude Managed Agents on Kubernetes. The developer has already stopped the dispatcher, which manages sandboxes, and deleted the sandbox pods. He now wants the servers down, and he wants confirmation that they have exited before he renames any database.

Two commands do this. The first scales the server Deployment to zero replicas, and the second waits up to 90 seconds for the server pods to be deleted:

```bash
kubectl -n cma-server scale deployment/$server --replicas=0
kubectl -n cma-server wait --for=delete pod -l anthropic.com/role=server --timeout=90s
```

Here `$server` holds the Deployment's name, set beforehand:

```bash
server=$(kubectl -n cma-server get deployment -l anthropic.com/role=server -o jsonpath='{.items[*].metadata.name}')
```

Everything must be stopped before the database swap, because otherwise sessions created since the backup can lose their files before they are copied. Once the servers are gone, the renames come next.